**Which marketing services does the Automations.app proposals plugin cover?**

Eight are named. The `marketing-proposals` component of Automations.app's Proposal & eSign Proposals plugin, listed in the Claude marketplace, writes marketing proposals for paid ads, SEO, CRO, social, PR, email, copywriting and content programs. An agency pitching an SEO engagement, an email program or a PR retainer would find its service in that description. Proposals for design, UX, web builds, IT or software fall under a different component of the same plugin, `creative-and-digital-proposals`, while `marketing-proposals` is the one whose listing names these marketing channels and programs.